**I'm new to all this and a bit puzzled. What human problem does WRTN think it's solving with AI companions?**

Loneliness in Korean cities. Anthropic's case study on WRTN, a consumer AI aggregator that uses Claude, describes Korea's fast-paced urban environment as one where keeping up traditional social connections is challenging. Djay Lee, WRTN's CPO and co-founder, put it this way: "If you're living in the city, you want to have meaningful connections with your friends, families, and loved ones. But often, you can't be and you're very lonely." WRTN's platform responds to that need in two ways, through interactive storytelling and through AI companionship.